**Q: I'm new to Code in Claude Desktop and just tried a plugin theme that's supposed to have sound. My volume is up, but it's totally silent. Is the theme broken?**

It may be fine. Claude Desktop v6.28899.6 (2026-11-20) added two things to plugin themes in Code: message styles and sound. Sound was made opt-in, playing only after you press the speaker in the session's title bar, so a theme with sound stays silent until then. Find the speaker at the top of your Code session, press it, and listen again. Also confirm that your app is v6.28899.6 or later, because that is the release that brought sound to plugin themes.